**`user.interrupt` is queued first and applied later**

`user.interrupt` asks a running Claude Managed Agents (beta) agent to stop, and the call that sends it returns as soon as the events are queued. At that point the agent may still be working. Two signs mark the gap before the agent applies the interrupt: the session status remains `running`, and the interrupt event's `processed_at` timestamp is `null`, which Python represents as `None`. The field is named `processedAt` in Java and PHP, and `ProcessedAt` in C# and Go.